Fresh tokens on every exchange come naturally when the Anthropic Go SDK calls your code for them. Write a function that accepts a `context.Context` and returns a JWT-SVID string and an error; the SDK invokes it before each Workload Identity Federation exchange. Here `source` comes from go-spiffe v2's `workloadapi.NewJWTSource(ctx)` and is released with `defer source.Close()`.

```go
fetchJWTSVID := func(ctx context.Context) (string, error) {
	svid, err := source.FetchJWTSVID(ctx, jwtsvid.Params{Audience: audience})
	if err != nil {
		return "", err
	}
	return svid.Marshal(), nil
}
```

With `audience` set to `https://api.anthropic.com`, the client is built as `anthropic.NewClient(option.WithFederationTokenProvider(fetchJWTSVID, option.FederationOptions{...}))`.